A technical writer had Claude Code rewrite a long configuration guide, then opened the review panel to check the result. It showed only a handful of lines and a note that more were hidden, and she wants to know why so much is left out.

She is using Replay Theater, a Claude Code mod from anthropics/claude-code-playground, and the short view is deliberate. A Write tool call can replace a whole file, so the mod's diff keeps only one line of context around each change and caps each step at 12 lines.

After 12 lines, the step shows "… N more lines". A skipped run of unchanged lines shows as "⋯". For a Write, the old text is read from disk just before the write, and files over 400 lines are shown as all removed, then all added, with no line matching.